**Q: I trade perpetuals and usually run screeners. Can the Nansen plugin in Claude find candidates for me, or does it only report on tokens I already know?**

It can find them. The Nansen plugin for Claude includes screening for opportunities, and its marketplace listing describes two kinds. Tokens can be discovered using market, flow, sector, age and trader filters. Hyperliquid perps (perpetual contracts on Hyperliquid) can be screened by open interest, funding and netflow. For example, a user might ask Claude for tokens narrowed by sector and age, or for Hyperliquid perps screened by funding. The tool list contains `token_discovery_screener`. All 13 of the plugin's data tools are read-only and consume Nansen API credits.